**Adding a new memory to a store through the API**

Suppose an agent should already know a formatting preference before any session runs. With Claude Managed Agents, you can seed a memory store (a beta, cross-session store of agent information) directly through the API by giving it a location and some text. Those two values are `path` and `content`, sent to `POST /v1/memory_stores/{memory_store_id}/memories`. The Python call below places the rule at `/preferences/formatting.md` in `store` using `memories.create`:

```python
mem = client.beta.memory_stores.memories.create(
    store.id,
    path="/preferences/formatting.md",
    content="Always use tabs, not spaces.",
)
```